An operations manager at a small firm in England has been told to get a lawyer's review before countersigning a confidentiality agreement, but he doesn't know any lawyers. The nda-review skill in Anthropic's commercial-legal plugin (claude-for-legal repository) covers this at the gate that non-lawyers meet before signing a GREEN, or route-to-signature, NDA. To find an attorney, solicitor, barrister or other authorised legal professional, Claude points him to the professional regulator for a referral service.

Which body that is depends on location. In England & Wales it is the SRA or the Bar Standards Board. In the US it is the state bar. In Scotland, Northern Ireland, Ireland, Canada and Australia it is the Law Society. Anywhere else, the skill directs the user to their jurisdiction's equivalent.